Explaining the same preferences, processes and domain expertise to Claude in each new conversation is repeated work. The alternative that Anthropic describes is to teach Claude a single time and get the benefit on every later occasion. The means for doing so is a skill, a set of instructions packaged as a simple folder. Anthropic's "Complete Guide to Building Skills for Claude" ranks skills among the most powerful ways to customize Claude.